**Q: Why would I test a higher Claude tier when my current one already passes the eval? I'm trying to spend less.**

Passing is exactly what creates the blind spot. A bottom-up cost sweep that finds quality fine and cost high at a lower tier has no trigger to escalate, so a cheaper and better option one tier up at low effort never gets tested. A single probe of the next tier up at low effort closes that gap.

The evidence is overlap in measured costs between adjacent tiers, which shows the hazard exists. The blind spot itself was not observed firing: in the program that measured the overlap, the mid tier's configuration also failed the quality floor, so even a bottom-up sweep would have escalated.